**How to change a participant's video quality in the Zoom Video SDK for Web**

These steps follow the video-rendering guide in the Zoom plugin for Claude, a partner-built plugin in Anthropic's knowledge-work-plugins repository. Quality levels come from the `VideoQuality` enum, `client` is the object from `ZoomVideo.createClient()`, and `stream` is the media stream from `client.getMediaStream()`.

**Step 1: Enable WebRTC mode if you will need HD.** According to the guide, 720P and 1080P require WebRTC mode. It is an option passed to `client.init()`:

```javascript
await client.init('en-US', 'Global', {
  patchJsMedia: true,
  webrtc: true,  // Required for HD video
});
```

**Step 2: Pick the new level.** Participant count is one basis for the choice. The guide's React `VideoGrid` example uses 360P while four or fewer participants have video on and drops to 180P above that number:

```javascript
const quality = participants.length <= 4
  ? VideoQuality.Video_360P
  : VideoQuality.Video_180P;
```

**Step 3: Detach first, then attach again.** The guide says to detach a video before re-attaching it at a different quality. Clear the container and append the new element.

```javascript
await stream.detachVideo(participant.userId);
const element = await stream.attachVideo(participant.userId, quality);

const container = document.getElementById(`video-${participant.userId}`);
if (container) {
  container.innerHTML = '';
  container.appendChild(element);
}
```

**Step 4: Target one element when needed.** `detachVideo()` accepts a second argument that detaches the user's video from one specific element. The guide locates it by selecting the `video-player` inside the user's container:

```javascript
const specificElement = document.querySelector(`#video-${userId} video-player`);
await stream.detachVideo(userId, specificElement);
```